**The five effort levels and what each does to Claude's adaptive thinking**

Effort is the setting that most affects how much Claude reasons before it answers on Claude Platform. It works together with adaptive thinking, in which Claude determines for each request whether to think and for how long. The developer supplies no token budget. Claude weighs how complex the input is and whether reasoning would improve the answer, so hard requests get the reasoning they need and routine ones stay fast. In one test at the default effort, a capital-city question took 0–6 thinking tokens, while a pricing problem with two options took 90–163.

Each effort level changes two things: how often Claude thinks and how deeply. At `low`, Claude thinks as little as possible and skips thinking where speed matters most. One step up, `medium` produces a moderate amount of thinking, and routine questions can still be answered with none. At `high`, Claude thinks on most requests that gain from it and goes deep on the complex ones.

Two levels sit above `high`. The `xhigh` level makes Claude think more readily and more deeply than `high` does, and it is intended for long exploration. At `max`, Claude thinks the most readily and the most deeply, and the only limit on the length of its thinking is `max_tokens`.

Because effort is the main control, it is set first, and prompt guidance comes afterward. No level on the scale, `max` included, guarantees that a response contains a thinking block, which is the content block that holds Claude's thinking.